A tenant-support chatbot for an apartment company is still on Claude Opus 5.5, and its developer wants evidence that no forgotten code path alters old turns. Reading the code turned up three edits, but there could be a fourth.

The prefix check test exists to expose edits that were missed. They matter because Claude Opus 5.6, by default, returns a 400 error when a thinking block is sent back after the `system` prompt, `tools`, or earlier messages have changed.

The developer can start the test on Claude Opus 5.5 for an early look, but that run has two gaps. It doesn't cover progress updates, the `thinking` blocks that hold text between tool calls, and it doesn't cover MCP tool lists. A run on Claude Opus 5.6 is therefore still needed before the chatbot's migration counts as tested.